A hedge fund analyst is valuing two unusual companies. One holds more cash than it owes, and the other has never borrowed. His spreadsheet shows a weight below zero for the first, and he suspects a formula error.

Both situations are named as special cases in the `dcf-model` skill, from the model-builder plugin in Anthropic's financial-services GitHub repository. They concern the weighted average cost of capital (WACC), which blends the cost of equity and the after-tax cost of debt. The skill defines net debt as total debt minus cash and equivalents, so when cash exceeds debt, net debt is negative. The debt weight is net debt divided by enterprise value, so it may be negative too, and the WACC calculation adjusts accordingly. For the second company, which has no debt, the skill sets WACC equal to the cost of equity.